Getting your own folder of instructions, scripts, and resources onto Claude Platform, and looking after it later, is a separate job from using it in a Messages API request. Such a folder is a custom Agent Skill, and the upload and management work goes through the Skills API. For request and response schemas, look to the Skill management API reference for CRUD operations (create, read, update, delete) and to the Skill versions API reference for handling versions.